Remote Control, the Claude Code feature for steering a local session from a phone or browser, is available on the Pro, Max, Ultra, Team, and Enterprise plans. API keys aren't supported. Team and Enterprise organizations have one extra step: an Owner must first enable the Remote Control toggle in Claude Code admin settings before the feature can be used.